Finding out why an ad campaign underperformed once meant exporting data from a half-dozen platforms and rebuilding the report by hand. A marketer can now put that question to Claude, get an answer drawn live from their ad and analytics platforms, and, with approval, have Claude pause or adjust the campaign in the same conversation. The Claude connector that does this comes from Supermetrics, a software startup based in Europe whose marketing data infrastructure serves more than 200,000 businesses.